**`CLAUDE_CODE_DISABLE_NONESSENTIAL_TRAFFIC`**

`CLAUDE_CODE_DISABLE_NONESSENTIAL_TRAFFIC` gained an extra effect in Claude Code 2.1.290, the release of October 5, 2026. In addition to what it already did, the variable began skipping the connection warm-up that happens at startup. Anyone who already sets it gets this behavior on 2.1.290 or later, and `claude --version` reports which version is installed.